For a concert-listings site, venue announcements have to become records with an artist and a venue. The developer currently pastes a sample record into the prompt, then searches Claude's reply for curly braces to cut the data out.

JSON outputs, part of structured outputs on Claude Platform, replace both steps. The developer describes the structure in one of two ways, as a JSON schema or as a type in their programming language, and sends it with the request. In the Python SDK the type can be a Pydantic model:

```python
from pydantic import BaseModel


class Listing(BaseModel):
    artist: str
    venue: str
```

A raw JSON schema goes in `output_config.format` with `type: "json_schema"`. Either way, a supported model such as `claude-opus-5-6` returns JSON that follows the schema, and that JSON is in the response's text content block. Rarely, a response might not match the schema.